**Does old reasoning count as input after switching up to Claude Fable 5.1?**

Yes. Take a coding agent that ran its first ten turns on Claude Opus 5 and now sends turn eleven to Claude Fable 5.1 with the same history. Every `thinking` block from those ten turns is fed to the newer model and included in the input token count, because Claude Fable 5.1 can read reasoning written by Claude Opus 5, Claude Fable 5 and other earlier models. The developer has nothing to strip or rewrite. The Claude API confirms that nothing was dropped by returning `input_transformations` as `[]`.